Tracking the next move, the decisions, the risks and the open questions from a Claude conversation is one stated purpose of the plugin called xTiles. Its Claude marketplace entry says that any conversation can become a living project in xTiles that holds those four items and stays current. The entry's wording is: "Turn any conversation into a living xTiles project: next move, decisions, risks, and open questions, always up to date."